**Q: My AI notetaker joins all my calls automatically. Fine to let it into MCP group meetings?**

No, keep it out of those calls. Third-party AI notetakers and meeting bots are not permitted in Model Context Protocol (MCP) working group or interest group meetings, per the MCP Code of Conduct. The only automated record a group meeting may use is the official Google Meet transcription.

If you want a written record to look back on, each MCP group meeting must have its notes published within 48 hours to the GitHub Discussion used for the meeting's agenda, in the Meeting Notes category.